**Does every error kill a Claude Managed Agents session? I'm used to job runners where any exception ends the run.**

No, the outcome depends on the kind of error. Claude Managed Agents treats two categories separately in the session lifecycle:

- A retryable error moves the session to `rescheduling`. In that status the session is ready for the orchestration system to pick it up.
- An unrecoverable error moves the session to `terminated`, which is irreversible and leaves the session unusable.

A session in `rescheduling` has therefore not ended. Be careful with the reverse inference for `terminated`, because sessions also reach it on normal completion; fetching the session tells the two apart. The errors themselves appear as `session.error` events in the event stream, not as a status value.